The bottom 3-5 performers of a period get specific data, hypotheses explaining the shortfall and recommended fixes, while the top 3-5 wins get specific data, a hypothesis for their success and guidance on replicating or scaling them. Anthropic's Marketing plugin places the weak results under the heading What Needs Improvement and the strong ones under What Worked, the fifth and fourth parts of a report built by its `performance-report` skill.